**Delete User Profile**

Delete User Profile is an endpoint of Anthropic's beta User Profiles API, in which each user profile represents an end customer that a platform has registered. The call uses the `DELETE` method and identifies the profile by the ID in the path:

```
DELETE /v1/user_profiles/{user_profile_id}
```

It deletes that user profile. The reference on platform.claude.com gives one example of when to use it: the end customer closes their account.